`mailchimp-campaign-drafts` is the drafting skill in Mailchimp Skills – Automations.app, a plugin in the Claude marketplace. It writes drafts of Mailchimp newsletters, launches or promotional emails. A draft comes with a subject line, preview text, body and a send-ready review checklist. The listing states one limit directly: "Does not send."